Generating a large Excel report, or writing rows sequentially, is the kind of .NET task suited to the DevExpress Excel Export Library, which produces Excel files by streaming and, according to the Claude marketplace listing, has a low memory footprint. The DevExpress Office & PDF File API plugin covers this library through its skill `devexpress-office-file-api-excel-export`.